**Which key scope lets you read plugin marketplaces**

Three scopes grant read access to a Claude Enterprise organization's plugin marketplaces over the Claude API. Two of them, `read:plugins` and `read:org_audit`, sit on an Admin API key, and either one is enough. The third, `read:compliance_org_data`, sits on a Compliance Access Key and is not accepted when the Compliance API is not enabled. A key with any of these, under that condition, can call List Plugin Marketplaces at `GET /v1/organizations/plugin_marketplaces`.